Wen is building a setup wizard around the Windows sandbox. It should keep one folder unreadable, show progress and let users opt out of profile access.

`installWindowsSandboxAsync()` in Anthropic Sandbox Runtime (srt, alpha on Windows) has options for its profile grant, which makes a user's tool directories readable:

```typescript
const r = await installWindowsSandboxAsync({
  srtWin,
  profileExclude: ['.myapp'], // extra paths to keep unreadable
  onProfileGrantProgress: line => console.error(line), // "12/57 top-level item(s) done"
  profileGrantTimeoutMs: 30 * 60_000, // the default
})
```

The timeout defaults to 30 minutes. `profileInclude` (`--profile-include <path>`, repeatable) adds readable directories. `onProfileGrantStart` receives one line, `windowsProfileGrantNotice()`, describing what is about to become readable, for the wizard to show. For the opt-out, `skipProfileGrant: true` (`windows-install --skip-profile-grant`) installs without the grant. Sessions then run, but nothing in the profile is readable beyond `filesystem.allowRead`.